**How to start a ticket classifier from Anthropic's sample prompt**

On its customer support solutions page, Anthropic credits Claude with helping customers faster through intelligent conversation routing, alongside two other benefits: personalized responses in any language across any channel, and lower resolution times and support costs with higher customer satisfaction. The same page offers a sample prompt that sorts support tickets into categories.

1. **Set the role.** The prompt opens: "You are an AI assistant specialized in classifying customer support tickets." The model's task is to assign the ticket to the most appropriate category from a predefined list and to give its reasoning.

2. **Supply the inputs.** Two template variables, placeholders in double braces that get replaced with real content, sit inside XML tags:

```
<category_list>
{{CATEGORY_LIST}}
</category_list>

<ticket_content>
{{TICKET_CONTENT}}
</ticket_content>
```

3. **Ask for analysis first.** Inside `classification_analysis` tags, the model quotes the most relevant parts of the ticket, notes how each category relates to it, argues for and against each category, and ranks the top 3 most likely categories.

4. **Request the decision in a fixed structure.**

```
<classification>
<category>Your chosen category goes here</category>
<reasoning>A concise summary of your reasoning for choosing this category</reasoning>
</classification>
```

5. **Iterate on the Claude Developer Platform.** Anthropic describes it as one platform to build, test, and iterate on an AI deployment. For developers, it names pre-built cookbooks and guides for building faster, the Workbench for improving and evaluating prompts, and prompt caching for optimizing intelligence and cost.